**How can I tell whether my plugin improves results at all?**

*I've built several plugins, and poking at them by hand only tells me that they load. Is there tooling to compare outcomes with and without one?*

Use `claude plugin eval`. With this command, you write eval cases, meaning test cases for the plugin, and compare the plugin's results against a run without the plugin. That run serves as the baseline for seeing what the plugin changes.

It answers a different question from the other Claude Code tools for plugin developers. `claude plugin validate` checks the plugin's files for syntax and schema errors, and `claude --plugin-dir` starts a session with your working copy loaded so you can try the plugin yourself.